**The `id` field of `OrganizationInfo`**

`id` holds the ID of the organization in the `OrganizationInfo` object, which the Claude API returns from `GET /v1/organizations/me` (Get Current Organization). The field is a string, and its format is UUID. Because the endpoint describes the organization associated with the authenticated API key, this value is the ID of that key's organization. An example value looks like this:

```json
"id": "12345678-1234-5678-1234-567812345678"
```